**I'd assume an older Claude model working hard would find more bugs than a newer one on its lowest setting. Did Deloitte's code review tests bear that out?**

They showed the opposite. In Deloitte's code review evaluation, Claude Opus 5.5 at its lowest effort setting caught 72% of the known bugs, while Claude Opus 5 at high effort caught 56%. Effort is the setting that determines how much a model reasons, checks and explores before it answers, and more effort often means more tokens. These are Deloitte's own figures, from test cases built with known defects, and code review is one of the two kinds of consulting work on which it tests Opus 5.5.